Claude Cowork uses the same connectors as Claude on the web and desktop. For the Claude Academy connector, the read-only link to Anthropic's free learning site at academy.claude.com, this means a single setup is enough. Connect it once under Customize → Connectors, and it becomes available in Cowork sessions for searching and reading Academy courses, tutorials, and use cases.